**Building a model picker**

A developer's data analysis notebook lets users choose a Claude model, and he wants to offer only those that can reason through a problem before replying. That feature is thinking on Claude Platform, and these models support it:

- **Fable:** `claude-fable-5-2`, `claude-fable-5-1`, `claude-fable-5`
- **Mythos:** `claude-mythos-5-2`, `claude-mythos-5-1`, `claude-mythos-5`, `claude-mythos-preview`
- **Opus:** `claude-opus-5-6`, `claude-opus-5-5`, `claude-opus-5`, `claude-opus-4-8`, `claude-opus-4-7`, `claude-opus-4-6`, `claude-opus-4-5-20251101`
- **Sonnet:** `claude-sonnet-5-6`, `claude-sonnet-5-5`, `claude-sonnet-5`, `claude-sonnet-4-6`
- **Haiku:** `claude-haiku-5-5`, `claude-haiku-4-5-20251001`

He can use these twenty identifiers as the allowed list for the picker. Two of them include a date suffix, `claude-opus-4-5-20251101` and `claude-haiku-4-5-20251001`, so he should copy those exactly. Thinking suits the notebook because it helps most with answers that depend on steps, including analysis, math, and coding.